**`content`, `content_sha256` and `content_size_bytes` on a memory version**

On a memory version from the Claude API's beta memory store endpoints, `content` is the memory's UTF-8 text as of that version. It is `null` when `view=basic`, when `operation` is `deleted`, or when `redacted_at` is set. `content_sha256`, a lowercase hex SHA-256 digest of 64 characters, and `content_size_bytes`, the size in bytes, are filled in whatever the `view`; only redaction or a `deleted` operation makes them `null`.

```json
{
  "content": null,
  "content_sha256": "ba7936d94c84d948a2232088f78228f175df6a8353b2d5bc9228eee5794a0024",
  "content_size_bytes": 28
}
```